**Some of our agents quietly stopped having web tools after we upgraded self-hosted Claude Managed Agents from 0.16.0, while others get refused outright. A colleague removed the `web_tools` settings during the upgrade. Bug?**

Both behaviors are expected. Deleting every `web_tools` setting is the fix for an `anthropic-messages` model gateway that rejects web tools, which can otherwise make model calls fail after an upgrade from 0.16.0 or earlier. Your colleague probably did it for that reason.

Once those settings are gone, agents fall into two groups. The server refuses any agent that names a web tool and leaves that tool on. All other agents lose the web tools with no error, which matches the quiet change you noticed.